**Q: Quick one for anyone using Amazon Bedrock with the Anthropic PHP SDK: are IAM users and the root user represented as caller types, or is that still missing?**

They are represented. Version 1.22.0 of the Anthropic PHP SDK, released on 2026-12-16, added two caller types for Amazon Bedrock: IAM user and root user. If you don't see them in your project, you are probably on a version older than 1.22.0 and should upgrade.

PHP code that handles Amazon Bedrock caller types one by one, and that was written before this release, has two more cases to account for.